Access Transparency status, meaning which of your organizations and workspaces record Anthropic personnel access to covered data, is something your Anthropic account team can tell you. One special case concerns companies that offer Enterprise Frontier Safeguards (beta) to their customers on Claude Platform, Claude Platform on AWS or Claude Models on Google Cloud (Anthropic managed). Different Access Transparency rules apply to them, but only in the organization that carries their customers' traffic.